A junior accountant working in Claude Code with the TRES Finance plugin notices a result that looks wrong and wonders what to type to get it reported. The plugin's feedback skill, `tres-request-skill-update`, is written to trigger on ordinary phrases. Its list includes "submit feedback", "report a bug", "request a feature", "something is broken" and "the MCP is returning wrong data", where MCP means the TRES MCP that supplies the plugin's TRES tools. Positive phrases count too, such as "I love this skill".

The skill also sets a limit. It is not meant to trigger on general questions about how a skill works. If the accountant asks how the reconciliation skill operates, that is a question to answer. The feedback skill applies only when the user wants to submit feedback or the conversation is ending.